**Two engineers discuss where a Claude API agent's instructions belong**

*Priya:* Our reporting agent has procedures for a dozen report types, all pasted into the system prompt. Most sessions use one.

*Tomas:* Those fit Skills. A skill is a folder with a `SKILL.md` file in it. By default Claude has only the description in context, and it reads the whole file when the task needs it.

*Priya:* Is that what tool search does?

*Tomas:* The goal is shared: a small fixed context, with detail loaded on demand. They cover different material, though. Tool search is for an agent with many tools where a request needs just a few. Skills are for task-specific instructions.

*Priya:* Some instructions aren't known in advance. Halfway through a session, we sometimes need to tell the agent to stop querying the staging database. I was going to rewrite the system prompt.

*Tomas:* That edit invalidates the prompt cache. Leave the prompt as it is and append an entry of this form to `messages[]`:

```
{"role": "system", ...}
```

The cached prefix stays intact, and no beta header is involved.

*Priya:* Won't Claude take it as something the user typed?

*Tomas:* A model that supports mid-conversation system messages treats it as an instruction with operator authority, meaning it comes from us as the people running the agent. It isn't read as user text.

*Priya:* And if our model doesn't support them?

*Tomas:* Then the fallback is a `<system-reminder>` text block inside the user turn. Confirm which case applies to our model before choosing.